**The `global` location**

`global` is the default location for Claude Models on Google Cloud (Anthropic managed), the offering where Anthropic operates the Claude API behind a Google Cloud project. Location is one of the values, along with the project ID and the workspace ID, from which the beta SDK clients build the endpoint. The variable `ANTHROPIC_GOOGLE_CLOUD_LOCATION` controls it, and the setting should stay at `global`, so a typical setup has no reason to set the variable.